**Giving a Managed Agents session something to do**

Communication with Claude Managed Agents (beta) is event-based: a client directs the agent by sending events to its session. Both the first instruction and any follow-up work travel the same way, as an event whose type is `user.message`. In Python, with an SDK `client` and an existing `session`, a request to summarize a README looks like this:

```python
client.beta.sessions.events.send(
    session.id,
    events=[
        {
            "type": "user.message",
            "content": [{"type": "text", "text": "Summarize the repo README"}],
        },
    ],
)
```

The instruction goes in the `text` field of a block with `"type": "text"`.